**Q: My MCP tunnel setup is misbehaving. I edited the proxy config and nothing changed. Does the mcp-tunnels plugin help with debugging?**

It does. The `/create-docker-mcp-tunnel` command in the mcp-tunnels plugin carries a troubleshooting matrix, and one of its entries matches your symptom: the trap that the config is not hot-reloaded. The matrix covers these issues:

- TLS handshake failures
- the gotcha that `routes` must be a map
- the `tls.key` permission issue
- the config-is-not-hot-reloaded trap
- upstream IP validation

Beyond fixing failures, the command also covers the operational basics for two maintenance tasks, token rotation and certificate renewal.